On her very wide monitor, a logistics planner notices that a dashboard stays centered and stops growing, while its title and filters sit at opposite ends of a dark bar. This is the layout CSS of the build-dashboard skill (`/build-dashboard`) in Anthropic's Data Analyst plugin (anthropics/knowledge-work-plugins).

```css
.dashboard-container {
    max-width: 1400px;
    margin: 0 auto;
    padding: var(--gap);
}
```

The `max-width: 1400px` caps the width, and `margin: 0 auto` centers the container. The bar is `.dashboard-header`, a flex row with the dark `--bg-header` background, `flex-wrap: wrap` and `justify-content: space-between`, which pushes its contents apart and lets them wrap. Text throughout uses the system font stack `-apple-system, BlinkMacSystemFont, 'Segoe UI', Roboto, sans-serif`, set on `body`.